How can an event-planning assistant discover, on live traffic, where its code alters past turns? Its developer also hopes the same run will show what losing that reasoning costs.

The first goal fits a header-only run of preserved thinking on the Claude API. Send the `thinking-binding-controls-2026-08-01` beta and leave `prefix_mismatch_behavior` unset. On a request that gets no error, a replayed `thinking` block that fails the prefix check (the conversation before it changed) is recorded as `thinking_mismatch_allowed`, and nothing is dropped. That makes it good for locating edits in production.

The second goal needs another run. Since the header alone drops nothing on those requests, it cannot measure enforcement. Set the behavior explicitly, next to your other `thinking` settings:

```json
"thinking": {
  "block_binding": {"prefix_mismatch_behavior": "drop_block"}
}
```